**Noting when a session moves to a particular model**

Camila manages a small engineering team and is curious how often sessions in Claude Code change over to an Opus model. Asking people to jot it in a spreadsheet has not worked.

Claude Code has two hook events for this: `PreModelSwitch` runs before a requested model switch, and `PostModelSwitch` runs after the session's model changes. For both, the `matcher` (the filter deciding when a hook fires) is evaluated against the canonical name of the model being switched to, which Claude Code derives from the `to_model` field. The matcher `claude-opus-5` names one model, `claude-opus-4-6|claude-opus-5` names two, and the regular expression `.*opus.*` covers any canonical name containing `opus`.

```json
{
  "hooks": {
    "PostModelSwitch": [
      {
        "matcher": ".*opus.*",
        "hooks": [
          { "type": "command", "command": "/path/to/log-switch.sh" }
        ]
      }
    ]
  }
}
```